A special education co-teacher needs to see, phase by phase, what each of three student groups gets. Three long paragraphs would be impossible to scan during class.

On its Word path, where `lesson.json` (the lesson's content file) is rendered into Word documents, the `k12-lesson-plan-creation` skill in anthropics/k12-teacher-skills puts parallel variants into one `table` block. This covers per-group supports, per-phase differentiation and tiered look-fors. Rows are phases or features, columns are the variants, and each cell holds about 25 words or fewer.

```json
{"type": "table", "headers": ["Phase", "Group A", "Group B", "Group C"],
 "rows": [["Launch", "…", "…", "…"]]}
```

Prose has a limit on that path too: a `paragraph` or `labeled` block is at most 3 sentences, and anything longer is split, bulleted or tabled. Section titles are heading blocks (`h2` or `h3`), not bold paragraphs.